**On my Mac, how can I confirm I have the native install of Claude Code and that my shell can reach it?**

Look at the path where the native installer places `claude` on macOS and Linux:

```bash
ls -la ~/.local/bin/claude
```

A symlink into `~/.local/share/claude/versions/` means the Claude Code native install is present. The path may instead hold your own custom launcher. `No such file or directory` means there is no native install, so install Claude Code unless you installed it another way, such as with npm, Homebrew, or a Linux package manager.

Next, run `which -a claude`. If `~/.local/bin/claude` exists but the output lists neither that file nor `~/.local/share/claude/bin/claude`, verify your PATH, the list of directories your shell searches for programs.